**Can I use a vault environment variable credential with a client that signs requests, like AWS SigV4?**

Such a client will produce an invalid signature. In Claude Managed Agents (beta), the secret of an `environment_variable` credential is substituted at egress, meaning as the request leaves, and never inside the sandbox. Code running locally reads an opaque placeholder, so a SigV4 client computes its signature from the placeholder instead of the real key.

The same mechanism affects clients that check the credential's format at startup: they see the placeholder and might reject it.

What does work is a client that sends the secret value verbatim in an outbound request. The value must also be in a location, header or body, that the credential's `injection_location` enables.